`/rewind`, the Claude Code command that opens the menu for restoring checkpoints, can undo some changes made by Bash commands. The condition is that Claude has already edited the file with its file editing tools in your conversation. From then on, rewinding also reverts what Bash commands do to that file afterward. A file modified only through Bash is outside this rule: it isn't tracked, stays as it is, and has to be reverted with version control such as Git.